Before his team adopts any add-on for Claude, Tomasz, an engineering manager at a robotics startup, writes down what it contains and what site it connects to. An engineer has asked for a way to look up machine learning research, so Tomasz needs that inventory first.

The engineer's request is for Papers with Code, a plugin in the Claude marketplace. Its page answers Tomasz under the heading "What's included," which names two components. The first, Paperswithcode, connects to paperswithcode.co. The second, pwc-mcp, is described as Papers With Code MCP tools for tasks such as searching and reading AI/ML papers.

Tomasz's note therefore has two entries: Paperswithcode, with paperswithcode.co as the site it connects to, and pwc-mcp. The address ends in .co, and he copies it exactly as listed.